How your back end reacts to a failed code exchange in Linked billing (Claude Platform OAuth, beta) depends on the kind of failure. When the request simply times out, submit the identical authorization code one more time. When the app is missing its operator service account or default workspace, or that workspace has been archived, the setup is what needs fixing. Those setup gaps are the usual cause of the response `unauthorized_client`.